Marisol runs data operations for an online bookshop, and her nightly job that tags new titles through the Claude API keeps ending in a connection error. She has already looked for blocking firewall rules, adjusted the network settings to allow the connection, and confirmed that no VPN is running. Now she wants a person at Anthropic to help, but she doesn't know where to ask.

The Claude Help Center gives her a direct route. For further assistance with a Claude API connection error, she can contact Anthropic's Support team by clicking the message icon in the bottom right of the Help Center. A second route exists inside a Claude Console account, where clicking her initials in the lower left corner and then "Get help" also reaches the Support team.